**Forum answer: "My extraction job gets a 400 from Claude Fable 5.2"**

*The question:* "I pull invoice fields out of documents with the Claude API. My request sets `tool_choice` to type `tool` so that my extraction tool is always called, and it passes `temperature` and `top_p`. With model `claude-fable-5-2` I get a 400 error. What did I break?"

*The answer:* Your request touches both groups of settings that can draw a 400 error from Claude Fable 5.2, so fix both.

The first is forced tool use, meaning a `tool_choice` that obliges Claude to call a tool. Claude Fable 5.2 rejects it. Type `tool` returns a 400 error, and so does type `any`, so swapping one for the other gets you nowhere. The documentation on thinking and tool choice covers this restriction.

The second is sampling. `temperature`, `top_p` and `top_k` are the sampling parameters, and certain values of them return a 400 error on Claude Fable 5.2. The Sampling parameters documentation lists which values those are. I wouldn't go looking for a value that passes, though, because Anthropic's guidance for this model is to leave all three out of the request.

Once the request goes through, two guides written for this model are worth reading. "Prompting Claude Fable 5.2" describes behavioral differences and prompting patterns specific to the model. If your job previously ran on Claude Fable 5.1 or on a Claude Opus model, the Claude Fable 5.2 migration guide explains what changes in that move.